**Q: Claude for Google Workspace is installed. Where do I open it?**

Open a Google Docs, Sheets, or Slides file and go to Extensions > Claude > "Open Claude." The first time, Google asks you to allow the permissions that Claude needs, so review them and click "Allow." Next, sign in with your Claude account in the sidebar. The extension is in beta for Pro, Max, Ultra, Team, and Enterprise plans. Enabling your connectors at this point is optional. After that, ask something about the file, such as "Summarize this document in five bullets" or "What does column F calculate?" If the file was already open during installation, reload it so that Claude appears under Extensions.